The value `api.stripe.com` comes already filled in when an admin connects Stripe to Claude Tag; it is the preset for the field called **Allowed websites**. The other value is the key that the admin created in Stripe, and it belongs in the field called **Claude's secret key**. Those two fields make up the Stripe connector's connect form.